Some organizations that run an LLM gateway (a proxy between Claude Code and the model provider) have developers sign in using a company account. A developer who sees the value `not signed in` after running `/status` in Claude Code should run `/login`. That value is reported on a line that shows up only under this company-account arrangement, and the line is named `Gateway sign-in`.